**No `messages` list for the beekeeper's question**

A developer building a hive-log app has started a hosted Claude session in Python and holds a string: "Compare this month's hive weights with last spring's." He looks for a `messages` parameter to put it in, as he would on the Messages API.

In Claude Managed Agents (beta, header `managed-agents-2026-04-01`), the task travels as an event of type `user.message`, whose `content` is a list holding a text block. It goes in the `events` list of the send call:

```python
with client.beta.sessions.events.stream(session.id) as stream:
    client.beta.sessions.events.send(
        session.id,
        events=[{"type": "user.message", "content": [{"type": "text", "text": task}]}],
    )
```

The order in this pattern is stream first, send second: the call sits inside the `with` block, where the stream is already open. Still within that block, `for event in stream:` reads what the session emits.